**Mistake or suggestion, the next eval waits**

Two routes can lead a hill-climbing round on a Claude-powered app into the eval's own harness. One is an accident, such as altering the wrong file. The other is deliberate: the analyzer subagent suggests a change and it lands in a file named in `_state.json.harness_paths`. Both end the same way under `/claude-api hillclimb`, with the following eval run halted, exit code 2 returned, and the user asked to see the diff and say OK. The mechanism responsible is the runner's hash comparison, known as the harness-integrity gate.